Deal history, IC decisions, relationships, documents and reports can all be queried from within Claude, with no spreadsheet to export and no context to copy and paste. That is the claim made in the Claude marketplace listing for a plugin that reaches Meridian data directly from Claude. The plugin is called Meridian AI.